An online tea seller has questions whose answers sit in different accounts: her ad platforms, her analytics, her product listings and her blog. She wants replies based on her own numbers.

According to its listing in the Claude marketplace, the Opus Growth plugin answers from the user's own data. On the advertising side, it covers Google Ads, Meta Ads (Facebook and Instagram), Microsoft Advertising (Bing Ads), TikTok Ads, LinkedIn Ads, ChatGPT Ads, Apple Ads, Snapchat Ads and Reddit Ads. Beyond ads, it draws on Google Analytics 4 (GA4), Google Search Console, Google Tag Manager, Google Business Profile, Google Merchant Center, YouTube and WordPress. The seller can check her accounts against those sixteen services and ask her questions in chat about the ones she uses.